**Why Claude Desktop allowed an SSH host that only one list names**

An administrator may find that Claude Desktop permits an SSH host present in the computer's `sshHostAllowlist` but missing from the server-managed one, or the reverse. One cause is merging: Desktop joins the two lists together, and an entry in either can be enough. Merging happens when the highest-ranked managed source has `managedSourcesBehavior` set to `"merge"`. Under that configuration, all sources should carry an identical `sshHostAllowlist`, so that combining them adds no unintended host.